**"Component selection" in the agent-sdk-workshop README template**

"Component selection" is a subsection of "What to tinker with" in the agent README template of anthropics/agent-sdk-workshop. It proposes two experiments, one that adds a sub-agent and checks for an improvement in a specific thing, and one that removes a category of tools and looks for what breaks. The bracketed placeholders are filled in for each agent:

```markdown
- Try adding [sub-agent X] — does it improve [specific thing]?
- Try removing [tool category Y] — what breaks?
```